A site reliability engineer is visiting family when he remembers a config cleanup he meant to start on his home workstation. Before leaving, he ran `claude remote-control` in the repository folder and left it running.

That command makes the folder available to Remote Control, the Claude Code feature that lets a phone or browser work with sessions running on his own machine. The workstation must be awake. He then picks the folder on whichever device he has:

- **At claude.ai/code**: he opens the environment selector and selects his computer or folder under **Remote Control**, or his computer under **Other machines**. If he selected a computer, clicking the folder shown beside the selector lets him choose a different folder.
- **In the Claude app**: he opens the **Code** tab, taps his computer in the **Devices** list and chooses the folder.

Then he sends his first message to begin the session.